Running the tool at once and replying with a single event is the right response to a permitted custom tool call in Claude Managed Agents. A custom tool is executed by the client, so the client owes the session its output, but it has no approval to collect. In TypeScript, the output travels in one `user.custom_tool_result` event sent through `client.beta.sessions.events.send`, with `custom_tool_use_id` set to the call's `event.id`. You can recognize a permitted call by its `agent.custom_tool_use` event, where the `evaluated_permission` field holds `"allow"`.